Claude Platform on AWS serves the beta `mcp_oauth_validate` endpoint, which probes a vault's MCP OAuth credential against its MCP server, at `https://aws-external-anthropic.$AWS_REGION.api.aws`. The curl POST is signed with `--aws-sigv4` and AWS access keys passed in `--user`. It also carries the session token in `x-amz-security-token`, the workspace ID in `anthropic-workspace-id`, the API version and the Managed Agents beta header.

```bash
curl https://aws-external-anthropic.$AWS_REGION.api.aws/v1/vaults/$VAULT_ID/credentials/$CREDENTIAL_ID/mcp_oauth_validate \
    -X POST \
    -H 'anthropic-version: 2026-10-21' \
    -H 'anthropic-beta: managed-agents-2026-04-01' \
    --aws-sigv4 "aws:amz:$AWS_REGION:aws-external-anthropic" \
    --user "$AWS_ACCESS_KEY_ID:$AWS_SECRET_ACCESS_KEY" \
    -H "x-amz-security-token: $AWS_SESSION_TOKEN" \
    -H "anthropic-workspace-id: $ANTHROPIC_AWS_WORKSPACE_ID"
```